"One thread, text only" describes the scope of live previews in Claude Managed Agents (beta), the opt-in feature that streams output ahead of the buffered event. A connection previews assistant text, and only for the thread that it is reading. Four things are never previewed on that connection: tool use, tool results, MCP results, and activity on any other thread. A subagent's text, for instance, is previewed on the subagent's own thread stream and not on the session-level stream.